**Q: I've long set `CLAUDE_CODE_DISABLE_ADAPTIVE_THINKING=1` to get a fixed thinking budget in Claude Code. After moving to Opus 4.7 it seems ignored. Did I break something?**

Nothing is broken; the variable doesn't apply to that model. Opus 4.7 and later, Sonnet 5 and later, Haiku 5.5, and the Fable models always use adaptive reasoning, where thinking is optional on each step. Neither the fixed thinking budget mode nor `CLAUDE_CODE_DISABLE_ADAPTIVE_THINKING` applies to them.

The setting works on Opus 4.6 and Sonnet 4.6. There, `CLAUDE_CODE_DISABLE_ADAPTIVE_THINKING=1` returns to the previous fixed budget, which `MAX_THINKING_TOKENS` controls. On Opus 4.7, use the effort level instead, for example through `/effort`, since it is the primary control for how much thinking happens.